# Worked example: a live tool-call count beside the Claude Code spinner

**Goal.** While Claude works, the Claude Code spinner should read something like `Thinking · tool calls: 2…`, with the number climbing as tools are used. A mod can do this. A mod is a Claude Code plugin whose hooks module registers event handlers, called hooks; use v2.1.287 or later.

**Solution, in JavaScript.**

```javascript
let calls = 0

export function register(on) {
  on('tool.call', async ($, e, next) => {
    calls += 1
    $.ui.invalidate('ui.render')
    return next(e)
  })

  on('ui.render', { component: 'Spinner' }, async ($, e, next) => {
    return next({ ...e, props: { ...e.props, suffix: ' · tool calls: ' + calls + '…' } })
  })
}
```

**Counting.** The `tool.call` event fires every time Claude is about to use a tool, which makes it the place to add one to `calls`. Returning `next(e)` afterward lets the tool go ahead as usual.

**Refreshing.** After the variable changes, `$.ui.invalidate('ui.render')` asks Claude Code to redraw the interface so the new number appears.

**Drawing.** The second hook carries a matcher, the filter object passed as the second argument to `on`. With `{ component: 'Spinner' }`, it runs when Claude Code draws the spinner. It copies the event, replaces the `suffix` prop, and passes the copy along, so the ordinary spinner remains and the count follows its word.

Between them, the two hooks use all three arguments that Claude Code gives any hook. The mods API, `$`, supplies the redraw method from its `$.ui` namespace. The event input, `e`, is plain data that the render hook spreads into a new object. The next handler, `next`, carries each event onward.